**Worked example: three requests handled with Claude for Microsoft 365 Install**

An administrator looks after the Claude Office add-in using the Claude for Microsoft 365 Install plugin, which provisions cloud access for that add-in. The plugin's command set is `/access-policies`, `/bootstrap`, `/consent`, `/debug`, `/entra-app` and `/export-data`. Three requests arrive, and each maps to one of these commands.

**Request 1: the tenant has not yet approved access.** Entra SSO (single sign-on) and Outlook Graph access both call for tenant approval. The administrator runs:

```
/consent
```

The command supplies Azure admin consent URLs. The approval given through them is a one-time step for the tenant.

**Request 2: a colleague reports that the add-in is missing.** The administrator runs:

```
/debug
```

A missing add-in is one of the deployment issues this command diagnoses. Had the colleague reported a connect failure or stale config, the same command would apply.

**Request 3: an employee's laptop is scheduled for a rebuild.** Ahead of the rebuild, the administrator runs:

```
/export-data
```

This produces a copy of the employee's add-in settings, MCP (Model Context Protocol) registrations, skills and chat history. Timing matters here, since the command is meant for use before the machine is rebuilt.